A developer is designing database columns for an internal inventory of his company's Claude workspaces. He had assumed that dates would arrive as whole numbers of seconds and that every identifier would begin with a short prefix.

The example response of the Claude API's Update Workspace endpoint (`POST /v1/organizations/workspaces/{workspace_id}`) shows different shapes. Both `created_at` and `archived_at` are timestamp strings, and `compartment_id` is a UUID-style string with no prefix:

```json
{
  "archived_at": "2024-11-01T23:59:27.427722Z",
  "compartment_id": "f8a7b6c5-4d3e-4f1a-8b9c-0d1e2f3a4b5c",
  "created_at": "2024-10-30T23:58:27.427722Z"
}
```

His parser should therefore read the two dates as text in the form `"2024-10-30T23:58:27.427722Z"`, which in the example carries six digits after the seconds and a trailing `Z`. The `compartment_id` column should hold hyphenated values such as `"f8a7b6c5-4d3e-4f1a-8b9c-0d1e2f3a4b5c"`, which look unlike the Workspace's `id` with its `wrkspc_` prefix.